An event can appear both in a session's history and on a newly opened stream, and printing it twice would repeat the agent's text. Python code that reconnects to Claude Managed Agents (beta) prevents this by comparing IDs. The stream opens and buffers, the history call runs inside it, and only unseen events are handled. Delta previews are not enabled on this connection, so `event_start` and `event_delta` are passed over. The calls involved are `client.beta.sessions.events.stream` and `client.beta.sessions.events.list`.

```python
with client.beta.sessions.events.stream(session.id) as stream:
    history = client.beta.sessions.events.list(session.id)
    seen_event_ids = {past_event.id for past_event in history}

    for event in stream:
        if event.type in ("event_start", "event_delta"):
            continue
        if event.id in seen_event_ids:
            continue
        seen_event_ids.add(event.id)
        match event.type:
            case "agent.message":
                for block in event.content:
                    if block.type == "text":
                        print(block.text, end="")
            case "session.status_idle":
                break
```